**I skimmed the tool list for Adobe for Claude and it looked like everything starts with `asset_`. Is it all asset tools?**

No. Besides the asset tools, whose names start with `asset_`, the Claude marketplace listing for the Adobe for Claude plugin includes nine others. Two carry the Acrobat name: `acrobat_proxy` and `acrobat_readonly_proxy`. Three mention boards: `boards_create_new_board`, `boards_add_items_to_board`, and `create_firefly_board`. The remaining four are `adobe_mandatory_init`, `animate_design`, `change_background_color`, and `convert_pdf_to_indd`. The asset tools are the larger group, with fifteen names such as `asset_search` and `asset_share_link`, which explains your impression.